Marguerite, a freelance web developer, inherits a client's repository. It contains an instructions file written for other coding assistants, and she notices Claude Code is picking it up. She would like to control that choice herself and is looking for where the option lives.

What she is seeing is a Claude Code behavior: if a project lacks a CLAUDE.md, Claude Code falls back to reading AGENTS.md as its instructions file. Anthropic makes this adjustable. The setting sits under Project instructions in Claude Code's configuration, which she opens by typing:

```
/config
```

From there she finds Project instructions and changes the behavior there. Left alone, Claude Code goes on loading AGENTS.md whenever the project has no CLAUDE.md.